A Zoom App that wants a meeting-level identifier in both the main room and the breakout rooms cannot rely on the parent meeting's UUID alone, since that value is null in the main room and set only in breakout rooms. The Zoom plugin for Claude handles this in its breakout room examples by calling `zoomSdk.getMeetingContext()` and using the room's own `meetingUUID` when no parent is present. The resulting expression is `context.parentUUID || meetingUUID`:

```javascript
const context = await zoomSdk.getMeetingContext();
// parentUUID is null in main room, set in breakout rooms
const parentUUID = context.parentUUID || meetingUUID;
```